`"if": "Bash(git *)"` on a Claude Code `PreToolUse` hook handler makes a script run when Claude uses `git` commands. It works together with the `Bash` matcher: the matcher selects calls to the `Bash` tool, and the `if` filter then looks at the command. In the settings below, the handler is a command hook that runs `check-git-policy.sh` from the project's `.claude/hooks` directory. The filter is best-effort, so enforcing an allow or deny belongs in the permission system.

```json
{
  "hooks": {
    "PreToolUse": [
      {
        "matcher": "Bash",
        "hooks": [
          {
            "type": "command",
            "if": "Bash(git *)",
            "command": "\"$CLAUDE_PROJECT_DIR\"/.claude/hooks/check-git-policy.sh"
          }
        ]
      }
    ]
  }
}
```